**Quick cheat sheet, please: which Claude Managed Agents events go in which direction?**

Events in a Claude Managed Agents session (beta) travel both ways.

| Direction | Events | Purpose |
| --- | --- | --- |
| You to the agent | `user.*` | Start a session and steer it as it progresses |
| You to the agent | `system.message` | Append system-level context |
| Session to you | Session, span and agent events | Report the session's state and the agent's progress |

As concrete cases, `user.message` is something your client sends, while `agent.message` and `session.status_idle` are things it receives. The notation `user.*` means the whole family of event types whose names begin with `user.`.